etoro's mobile app was rebuilt in its entirety on a modern React Native stack in months instead of years, according to Anthropic's case study. Most of the new code was written with Claude Opus 4.8, and a small hybrid team of engineers and Claude shipped the complete replacement on time. CEO Yoni Assia called the result the best app etoro has built.